A `uprof_` ID, which identifies an end customer's user profile, should be sent on Amazon Bedrock, Vertex AI or Microsoft Foundry only after a link is in place. The link connects your cloud account to the organization where the profiles were created. On Bedrock you link the AWS account, and on Vertex AI the Google Cloud project. On Foundry you link the organization that holds the Foundry resource, and this applies only to deployments hosted on Anthropic.